An agent with lengthy system instructions may have its history summarized several times by threshold compaction, the Claude Messages API beta behind the `compact-2026-01-12` header. Ideally each round writes just the new summary to the prompt cache, while the instructions keep coming from cache. That outcome requires caching the system prompt separately from the conversation, which you do by adding a `cache_control` breakpoint at the end of the system prompt.